**Recipe: show a price preview beside a "Send" button (Claude API, TypeScript)**

**Goal.** A writing tool lets authors submit whole chapters to `claude-opus-5-6`. It should display a likely input cost first, so that the author can decide whether to proceed.

**Technique.** Token counting is the Claude API strategy that runs ahead of a request. In the TypeScript SDK, `client.messages.countTokens` resolves to an object, and that object's `input_tokens` field states how many input tokens the planned request contains.

**Steps.**

1. Build `messages` and `system` as they will be sent.
2. Count them.
3. Multiply the count by the model's price per input token.
4. Format the result for display.

```typescript
const countResponse = await client.messages.countTokens({
  model: "claude-opus-5-6",
  messages: messages,
  system: system,
});
const estimatedInputCost = countResponse.input_tokens * 0.000004;
```

**The rate.** For `claude-opus-5-6`, 1M input tokens are priced at $4, which is $0.000004 per token. The multiplication therefore yields dollars:

| `input_tokens` | Estimated input cost |
|---|---|
| 8,200 | $0.0328 |
| 50,000 | $0.2000 |
| 250,000 | $1.0000 |

**Wording the label.** The preview should say "estimated input cost". A token count multiplied by a per-token input price is an estimate, and it says nothing about the cost of the output that the model will generate. If the tool later offers a different model, step 3 needs that model's input price in place of `0.000004`.